A real-estate startup's listing-writer agent needs a credential that arrived as a JSON key file rather than a string. The developer pointed the server at the file's location on her laptop, and the container couldn't find it.

The Docker Compose stack of self-hosted Claude Managed Agents takes credential files through mounts. She puts the file beside `docker-compose.yml`, then adds a line like this to the `x-server-mounts` list in `docker-compose.yml`:

```yaml
- ./gcp-key.json:/etc/cma-server/gcp-key.json:ro
```

The path after the first colon, `/etc/cma-server/gcp-key.json`, is where the file appears inside the container. That is the path the server needs. She uses it as the value of the setting that names the file, or as a variable's value in `.env`, with that variable's name added to the `environment:` list of the `cma-server` service. Running `docker compose up -d` applies the edits.